# Scenario: an Organization Admin on Legacy ZDR attaches a CMEK key

Priya is an Organization Admin on Claude Platform, and her organization has legacy zero data retention (Legacy ZDR). A customer-managed encryption key (CMEK) is ready in Azure Key Vault, and she wants it on a new workspace.

She opens the Data retention page in the Claude Console and at first sees no **Encryption keys** section. Choosing **Organization** from the dropdown menu at the top brings it up. She clicks **Add key**, types a **Display name**, picks **Azure Key Vault**, and clicks **Continue**. In the next dialog she fills in the key details and clicks **Add**.

The key is now listed under **Encryption keys**. Priya clicks **Verify** beside it and gets **Connected**, the result of a passing check. A failing check would have produced **Connection failed**.

Before going further she confirms that the workspace and key are the right ones, since attachment is final. The workspace can never drop this key or trade it for a different one, and deleting the key would leave Anthropic unable to recover the data under it.

She selects the workspace in the same top dropdown. Because of Legacy ZDR, **Encryption key** stays hidden until she selects **Standard data retention**. With the setting visible, she chooses the key and clicks **Save**. Saving calls for two acknowledgments in her case: **Accept** on the data retention terms, which applies to Legacy ZDR organizations, and the checkbox stating that she has read the CMEK documentation, followed by **Confirm**.

The Console reports **Workspace settings updated.** Once the key has taken effect, the cloud provider's audit log records Anthropic's calls to it.